A data engineer named Tomás notices that his export of long remote Claude sessions always stops at exactly 100 messages. He has started trying to decode the token in the response to guess where the next batch begins.

He doesn't need to. The Compliance API endpoint for retrieving remote session messages is paginated. The `limit` parameter defaults to 100 and accepts values from 1 to 1000. Each response carries a `next_page` token, which he sends back unchanged as `page`, repeating until `next_page` is null:

```
GET /v1/compliance/apps/sessions/remote/{claude_remote_session_id}/messages?limit=1000
GET /v1/compliance/apps/sessions/remote/{claude_remote_session_id}/messages?limit=1000&page={next_page}
```

The token is opaque and its format may change without notice, so parsing it is a mistake. Messages arrive oldest first by default (`order=asc`). If Tomás wants the latest messages at the top, he adds `order=desc`.